**Q: When my marketplace command fails on someone else's machine, I have nothing to debug with. What should it print about their environment?**

Have it print diagnostic information when an operation fails. The marketplace-considerations reference of the command-development skill, in the plugin-dev plugin of anthropics/claude-plugins-official, recommends this and shows an environment block with four items:

```markdown
Environment:
- Platform: $(uname)
- Shell: $SHELL
- Working directory: $(pwd)
- Command: /command $@
```

These lines report the platform from `uname`, the shell from `$SHELL`, the current directory from `pwd`, and the command together with its arguments from `$@`; `/command` is the placeholder name. The example explains that the information helps debug the issue, and it closes by asking the user to include it: "For support, include the above diagnostics."